In Anthropic's "Complete Guide to Building Skills for Claude," a skill is defined as a set of instructions that teaches Claude how to handle specific tasks or workflows. The instructions are packaged as a simple folder. The definition has three parts: the content is instructions, the form is a folder, and the purpose is to teach Claude a particular task or workflow.